The Claude API's preserved-thinking conversation check counts every difference as an edit unless it is on a specific ignore list, which includes items like `cache_control` markers, key order and tool order. Changes to `tool_use.input` values, tool-result text, image bytes and interior whitespace all count. On models with preserved thinking, such as Claude Fable 5.2 and Claude Haiku 5.5, an edit to an earlier turn invalidates every thinking block after it, losing that reasoning (`drop_block`) or failing the request (`error`).